A real estate site generates property write-ups of a consistent length. On Claude Sonnet 4.6 they always finished under the output cap. On Claude Sonnet 5, with thinking disabled and write-ups of similar length, the last paragraph sometimes gets cut off.

The tokenizer is a likely cause. Claude Sonnet 5 uses a new tokenizer, the component that divides text into tokens, and it produces approximately 30 percent more tokens for the same text. Because `max_tokens` is a hard limit on total output, a value tuned for Claude Sonnet 4.6 might truncate equivalent output on Claude Sonnet 5.

The developer should revisit the limit and give the write-ups more room. The 30 percent figure is approximate: the exact increase depends on the content and the shape of the workload, so the site's own listings are the right material for checking a new value.